The permissions on GitHub look correct to Ravi, who runs IT for a chain of gyms, yet the repository list in Claude's admin panel is still missing the ones he wants reviewed automatically.

When repositories don't appear for Code Review for Claude Code and the Claude GitHub App's access has already been confirmed, a further step is to refresh the GitHub connection. Ravi goes to his Claude connectors at https://claude.ai/customize/connectors/yours, disconnects GitHub, and connects it again. Which repositories the App can access is still managed on GitHub's side.

If the repositories remain missing, he contacts Anthropic's Support team and gives two details so they can investigate: his organization name and his GitHub organization name. Code Review is a feature of Team and Enterprise plans and is unavailable with zero data retention enabled.